**New to SPIFFE on Kubernetes. How does my app inside a pod even see the Idira SWA Agent so it can authenticate to the Claude API?**

Through a mounted socket directory. When the app uses a token provider, a function that fetches its JWT-SVID (the short-lived identity token from Idira Secure Workload Access) for Workload Identity Federation, add a `hostPath` volume for `/tmp/swa-agent/public` and mount it at the same path in the application container. Then point the SPIFFE client library at the socket inside it:

```bash
export SPIFFE_ENDPOINT_SOCKET="unix:///tmp/swa-agent/public/api.sock"
```

Be selective about what gets access to that socket. A process that can fetch your workload's JWT-SVID can call the Claude API as your workload.